# Design note: what Claude Code Remote Control does when a remote input is missing

Remote Control passes messages, files, and dialogs between a Claude Code session on your machine and your phone or browser. Sometimes a file or an answer never arrives, and the outcome depends on what is missing.

**A file fails to download.** The message is not held back. Claude gets your text along with whichever attachments reached the machine, and Claude Code puts a note where the others would have been:

```text
[1 of 3 attachments did not arrive]
```

**A permission prompt or `AskUserQuestion` question goes unanswered.** Claude Code leaves these forwarded dialogs open until you respond.

**Certain other dialogs go unanswered.** The model-choice prompt that follows a safety refusal is one example of a forwarded dialog with a deadline, which is five minutes by default. When it closes, Claude Code proceeds with the dialog's no-action default. The `dialogExpiry` setting changes or disables the deadline and requires Claude Code v2.1.224 or later.

**The Fable usage-credits consent prompt goes unanswered.** This prompt can also close when the `dialogExpiry` deadline passes. Claude Code then ends the turn, and the request is not sent.

**A confirmation isn't offered remotely at all.** Team and Enterprise members who lack billing access ask their admin for usage credits through `/usage-credits`, but the confirmation that sends the request appears only in the interactive CLI. Typed from mobile or web, the command sends nothing to the admin and tells the member to run it in the CLI.